**Worked example: adding a Claude beta request to an existing C# project**

Suppose you have a C# console project with its own `.csproj`, the `Anthropic` package is already referenced, and you want to call a Claude API feature that sits behind an `anthropic-beta` header.

Begin with the project file. Anthropic C# SDK examples are written for projects with `ImplicitUsings` enabled, as `dotnet new console` sets up. Say this `.csproj` lacks the `<ImplicitUsings>enable</ImplicitUsings>` line. You then add by hand any of `System.Linq`, `System.Collections.Generic`, `System.Threading.Tasks` and `System.IO` that the code uses.

Next, keep the head of `Program.cs` free of a `#!/usr/bin/env dotnet` shebang and a `#:package Anthropic@*` directive. Those lines are for .NET file-based apps, and a build through this `.csproj` would stop with `CS1024: Preprocessor directive expected`.

Because the feature is beta, the types come from `Anthropic.Models.Beta.Messages` and the call goes to `client.Beta.Messages.Create`, not `client.Messages.Create`:

```csharp
using System;
using Anthropic;
using Anthropic.Models.Beta.Messages;

AnthropicClient client = new();

var response = await client.Beta.Messages.Create(new MessageCreateParams
{
    Model = "claude-opus-5-6",
    MaxTokens = 4096,
    Betas = ["<beta-flag>"],
    Messages = [ new BetaUserMessageParam { Content = "..." } ],
    // Tools = new BetaToolUnion[] { new BetaSomeTool { ... } },
});

Console.WriteLine(response);
```

Replace `<beta-flag>` with the feature's flag, since `Betas` is where beta flags are listed. The user turn is a `BetaUserMessageParam`, the beta counterpart of `UserMessageParam`. For a tool feature, uncomment the `Tools` line: beta tools travel in a `BetaToolUnion` array, and `BetaSomeTool` gets swapped for the real beta tool type.